"Cost computed from recorded tokens" is a check in the audit checklist of Anthropic's eval-audit-and-sweep skill. It says an eval's cost per trial should be derived from the recorded token counts and the relevant per-token prices, not from a flat assumed rate. Those prices include any separate rates for cached input, reasoning/thinking tokens or tool use. When the grader is itself an LLM, the checklist wants its cost recorded separately from the cost of the system under test, so that it does not dampen relative differences between sweep arms (the configurations that a sweep compares).